An IT contractor exported a client's Claude Office add-in data on a Mac with the claude-for-msft-365-install plugin's export script. To be thorough, he opened the copied database and ran `PRAGMA integrity_check`, then `SELECT count(*)`. Both failed with `no such collation sequence: IDBKEY`, and he worried the backup was damaged.

The error is not a sign of corruption. A collation is a rule for ordering values, and WebKit registers the `IDBKEY` collation at runtime. The `sqlite3` command-line tool has no way to do that, so both statements fail. The same error appears on the original IndexedDB file too, so it says nothing about the copy.

To test whether the copy is whole, he compares this total on the copy and on the original:

```bash
sqlite3 <path>/IndexedDB.sqlite3 'SELECT sum(length(value)) FROM Records;'
```